Administrator standing comes with the server API key of a self-hosted Claude Managed Agents server. A pause sent with `x-api-key: $ANTHROPIC_API_KEY` is therefore an administrator's pause. Under the built-in roles, an administrator is the only one who can lift a pause that an administrator set, so an agent's creator who lacks that role can't unpause an agent that was paused with the key.